A power cut took down the machine behind a library's catalog-tagging agent partway through a batch. After the reboot, some jobs were still assigned to the process that died, and the librarian-developer began sketching a script to requeue them.

No script is needed. With Claude Managed Agents (beta) on a self-hosted environment, a worker claims work items from Anthropic's queue, and the mid-level work poller has an option for this case: `reclaim_older_than_ms` re-claims items leased to a dead worker. A second option, `drain`, makes the poller stop once the queue is empty, which suits a batch that should finish and exit. In Python:

```python
async for work in client.beta.environments.work.poller(
    environment_id=environment_id,
    environment_key=environment_key,
    reclaim_older_than_ms=2000,
    drain=True,
    auto_stop=False,
):
    ...
```

Here `auto_stop=False` applies because the container launched for each item owns the stop call. The Go SDK calls the two options `ReclaimOlderThanMs` and `Drain`.